When a private equity firm worries that earnings could fall across its holdings, it can ask Claude which companies would be at risk of breaching their debt covenants under a 15-25% EBITDA decline, and what actions to take. If the firm's portfolio data and calculation functions live in Databricks and the Databricks connectors are set up, Claude can work from those internal resources. Its answer might lay out breach risk for each company under each decline scenario. This use of the integration is the covenant breach risk assessment.